**Q: We reconcile expense sheets by asking Claude Sonnet 5.5 for a JSON total through structured outputs at `low` effort. It's only addition, so why are some sums off?**

The model may be skipping its thinking. When a JSON request needs a few steps of working out, Claude Sonnet 5.5 often answers without thinking first. Totaling figures from a document is one such task, as are applying a rule and ranking items. The tendency is strongest at `low` and `medium` effort, the setting that controls how much the model thinks.

Structured outputs make this matter more. They limit the response text to JSON that matches your schema, so the model has no room to do the arithmetic in the reply. Thinking is the only place left to reason, and when Claude Sonnet 5.5 skips it, accuracy can drop.